**I turned thinking off on the Claude API and the speedup was smaller than I hoped. What should I look at?**

Start with the output tokens. Disabling thinking removes the thinking tokens, but some Claude models respond by moving their reasoning into the visible reply. The reply then grows, and writing that extra text takes time, which can eat into the gain you expected. This behavior differs between models, so measure it on the one you use. When you compare a run with thinking on against a run with thinking off, record output tokens per task alongside the seconds, and read a few replies to see whether reasoning has appeared in them.